Updates and deletions of a user's private Claude Code memory, as synced to Anthropic servers, leave an entry in the Compliance API activity feed (`GET /v1/compliance/activities`). The entry says how many memory file paths were created or updated (`keys_written_count`) and how many were removed (`keys_deleted_count`). If the whole synced memory for that scope went away in a single request, the entry has `deleted_all` equal to true. These entries have the activity type `claude_code_user_memory_updated`, defined by the `ClaudeCodeUserMemoryUpdated` object.